The `--bedrock-region` flag tells the Anthropic CLI (`ant`) to select Amazon Bedrock, and `ANTHROPIC_BEDROCK_REGION` does the same job from the environment. Both need `ant` 2.15.0 or later. In the CLI's first-match-wins credential order, the Bedrock step comes after Microsoft Foundry and just before the active or default profile stored on disk.